The marketing-monday skill in Anthropic's Small Business plugin, which writes a weekly growth brief, lists approval gates marked "must hold." A public response to a customer review is posted only after the owner approves that specific review's reply. Win-back messages to quiet customers are never sent from this command, since that work belongs to the separate `/reactivate` command. Competitor intelligence does not trigger any pricing change or campaign action; on that point the skill's instruction to Claude is "Recommend and stop."